**My manager wants proof before we change an agent that risk detection called risky. Does self-hosted Claude Managed Agents show why it was flagged?**

Yes, and it's two selections away. Open the **Risk detection** page in the console on your server, where a finished check lists one row for each risk and agent, high risk first. Select the risk, then select a session. That view gives you three things: the finding, the evidence, and a recommended fix. The evidence is what to show your manager, and the recommended fix is a starting point for the change. If the page still reads **Check running**, wait for the check to end, which can take several minutes.